**Q: Say I've found an interesting paper and want to know whether the result holds on our own data. What actually happens if I hand it to Claude Code?**

Anthropic's guide "The AI Investment Firm" describes a paper-replication workflow for this case. The researcher gives Claude Code the paper as a PDF. Claude Code reconstructs the paper's methodology against the firm's internal data and tries to reproduce the result. It then runs out-of-sample checks, which test the finding on data outside the original sample, along with robustness checks. Finally, it writes a verdict and leaves the code ready for review. The guide's wording is that Claude Code "tries to reproduce" the result, so reproduction is an attempt.